**Programmatic tool calling results on τ²-bench**

Programmatic tool calling, the Claude API feature in which Claude's code calls tools from a code execution container (`code_execution_20260120` or later), does not save tokens on every workload. Anthropic evaluated it internally on τ²-bench, covering the airline, retail and telecom domains, with a production Claude model of unspecified version. Each turn in that benchmark makes one or two sequential tool calls. Scores stayed the same with the feature on, and cost rose by roughly 8 percent. Sequential single-call workflows do not benefit from it.